**Q: Okay, so I've got a memory store set up with the Anthropic TypeScript SDK, and it's sitting there empty. Where's the call for putting an entry in it, and for seeing what it holds afterwards?**

The individual entries are called memories, and they have their own beta sub-resource, `client.beta.memoryStores.memories`.

Pass your store's ID to `create` to add one. That call sends POST /v1/memory_stores/{memory_store_id}/memories and returns a `BetaManagedAgentsMemory`. Pass the same ID to `list` to see the store's memories. It sends GET to the same path and returns a `BetaManagedAgentsMemoryListItemsPageCursor`, a type name that includes `ListItems`.

```ts
client.beta.memoryStores.memories.create(memoryStoreID, { ...params });
client.beta.memoryStores.memories.list(memoryStoreID, { ...params });
```